**Q: Surely a tool call waiting for permission in Claude Managed Agents times out and gets skipped eventually? I'd rather not write a handler.**

You need the handler, because a paused call waits indefinitely. A tool-use event on the session's event stream carries an `evaluated_permission` value. When it is `ask`, the call is on hold until your client answers with a `user.tool_confirmation` event.

An unanswered call can also hold up the rest of the conversation: without async tools, the paused call blocks new messages. Send the confirmation when the tool-use event arrives, and do so for every event marked `ask`. A client that ignores a single one leaves that call pending.